**The security proxy in Anthropic-hosted Claude Code cloud environments**

The security proxy is the point that outbound traffic from a Claude Code cloud session's VM passes through when the environment is Anthropic-hosted. Some package managers don't work correctly with it, and Bun is one example. This matters for SessionStart hooks, the commands that Claude Code runs when a session starts or resumes: a hook that installs dependencies with one of these package managers is exposed to the incompatibility.